An advertiser running Click-to-WhatsApp ads may want to trace attribution from spend through to qualified chats, and to plan or audit the ads themselves along with their copy and conversation starters. Within the WhatsApp Business Skills plugin that Automations.app lists in the Claude marketplace, this planning and auditing work is handled by the skill called `whatsapp-click-to-whatsapp-ads`.